Secrets and skill files don't come along when you import resources with the Anthropic Terraform provider, so the configuration that Terraform generates is missing them and you add them yourself. Put skill files in the `file` blocks of each skill. Secrets have two homes: vault credentials and a deployment's GitHub repository. In both, they go in write-only arguments, which you can recognize by the `_wo` suffix on their names.